**What changed for web fetch in September 2026?**

*Hi! I use the web fetch tool, and I've come across two names I don't recognize, `content_too_large` and `url_sources`. Are they both errors? Which CLI version knows them?*

Only the first is an error. `content_too_large` is an error code for the web fetch tool (`web_fetch`), and the Anthropic CLI (`ant`) added it in version 1.32.0, released 2026-09-10. `url_sources` is a separate addition to the web fetch tool that came five days later, in version 1.33.0 (2026-09-15). A CLI at 1.32.0 therefore has the error code but lacks `url_sources`, while 1.33.0 and later have both.